A Tier 2 SDK under SEP-1730, the Model Context Protocol (MCP) tiering proposal created on 2025-10-29, must publish a roadmap that shows its intent to achieve Tier 1, the fully supported level. There is one exception. If the SDK will remain in Tier 2 indefinitely, it publishes a transparent roadmap instead, covering the SDK's direction and its reasons for not being feature complete. The proposal is Final and records this rule as accepted.